An engineer at a property-listings startup runs an agent that browses competitors' pages. The job involves no text entry, so she wants the typing action taken away while everything else stays as it comes.

In a Claude Messages API request, the browser toolset lets her do that with one override. The toolset is a single nameless `tools` entry for the browser tool family, and its `configs` object is keyed by member name, a member being one part of that family:

```json
{"type": "browser_toolset_20260801", "configs": {"type": {"enabled": false}}}
```

The word `type` appears twice with different meanings. The outer `type` identifies the toolset, while the key inside `configs` names the member called `type`. Because its `enabled` resolves to false, that member is withheld from the schema served to the model. Members with no key in `configs` keep their own defaults.